When two related entities close the month and their intercompany balances disagree, someone has to line up both subledgers, classify each difference, and write journal entries with a memo and a reference to the supporting record. Finance teams can hand that work to Claude Cowork, which does the matching, the sorting and the drafting. On Claude Academy the task appears among the Finance use cases, marked as a 10-minute exercise.